Lucía has validated her idea for a tool that helps landlords track repairs, and she wants to open Claude Code tonight and start generating features.

Anthropic's Founder's Playbook for AI-native startups advises one step first. Before Claude Code writes a line of production code, she should use Claude to define and document the architectural decisions that will govern the build: the patterns to follow, the dependencies to avoid, and the tradeoffs being made and why. The output becomes an architectural context document that sets the guardrails Claude Code operates inside.

The playbook explains the cost of skipping this. Each session starts from scratch, and Claude Code is forced to infer its own structural assumptions. The codebase ends up functional but structurally incoherent, and iterating on or scaling it wastes time and tokens. Sooner or later, the playbook says, the code collapses and forces a rebuild from scratch.